Adding, changing or deleting a policy setting on a Zoom Phone shared line group happens at `/phone/shared_line_groups/{slgId}/policies/{policyType}`, where POST is `addSLGPolicySubSetting`, PATCH is `updateSLGPolicySubSetting` and DELETE is `removeSLGPolicySubSetting`. Reading or updating the group's policy itself uses the shorter path `/phone/shared_line_groups/{sharedLineGroupId}/policies`, with no policy type. There, GET maps to `getSharedLineGroupPolicy` and PATCH to `updateSharedLineGroupPolicy`, per the Phone reference in the partner-built Zoom plugin in anthropics/knowledge-work-plugins.